An invoice-parsing service sees status 429 on its trace export in the morning and status 413 in the afternoon. Its developer needs to decide whether the collector lacks capacity or dislikes what it is sent.

Claude API OpenTelemetry delivery errors fall into groups that answer this. The API sends spans to a destination's OTLP endpoint and reports the HTTP status of a failure. Status 408, 429, or any 5xx suggests that the endpoint was overloaded, was rate limiting, or hit an error of its own; the API retries these later, a limited number of times. A 4xx other than 401, 403, 404, 408, or 429, such as the 413, suggests that the endpoint refused the request, with size or format as possible reasons. The morning error therefore points to load or rate limits, and the afternoon error points to what the endpoint is set to accept.